A garden-centre company is opening four new branches, and its HR coordinator, Fenna, has to set up staff groupings for each branch and bring in dozens of new people. Doing this one entry at a time would take her days.

Her company uses Oneteam, whose connector in the Claude marketplace has features for organisations and people. Claude can list her organisations and their structure, which Oneteam divides into communities, teams and function groups. It can create communities, teams and function groups in bulk, and it can invite new members by email and assign them to communities and function groups. The connector's tools include `list_my_organisations`, `get_organisation_structure`, `create_organisation_structure` and `invite_user`.

Fenna could ask Claude to show the current structure, create the groupings for the new branches in bulk, and then invite the hires and assign them. Every tool operates on one organisation she belongs to.